Two engineers at a wine importer split a project. One builds a chat window where sommeliers ask Claude about pairings and want something to read while they wait. The other builds a back-office assistant that calls the company's shipment tools. Each wants a finished example to learn from before writing code.

Anthropic's thinking documentation for Claude Platform has two worked examples, one for each engineer. Thinking is the work Claude does before it answers. "Streaming thinking summaries" suits the chat window: it shows a summary of Claude's thinking as it arrives, and then the answer. "Build an agent that thinks across tool calls" suits the back office: it builds a small inventory agent that reasons between tool calls and keeps its reasoning from one turn to the next.

Thinking is a stable feature on the Claude API, with supported models that include `claude-opus-5-5` and `claude-sonnet-5-5`.